Yusuf glues his search hits together with newlines before sending them to Claude, and nothing marks where one travel-policy passage ends and the next begins. He also needs the raw hits separately, to score his search.

The Python function `retrieve_level_two` in the Claude Cookbook RAG (retrieval augmented generation) guide, published July 2, 2024, handles both needs. It fetches up to three chunks from `db`, a summary-indexed vector database, and wraps each chunk's heading, text and summary in `<document>` tags:

```python
def retrieve_level_two(query, db):
    results = db.search(query, k=3)
    context = ""
    for result in results:
        chunk = result["metadata"]
        context += f"\n <document> \n {chunk['chunk_heading']}\n\nText\n {chunk['text']} \n\nSummary: \n {chunk['summary']} \n </document> \n"
    return results, context
```

It returns a pair: `results`, the list of search hits, and `context`, the concatenated string that is ready to drop into a prompt.